**Limits of the `model_access` setting**

`model_access`, part of the Compliance API's effective organization settings response (GET `/v1/compliance/organizations/{organization_id}/settings`), reports organization-wide model access but does not fully determine what a member can use. That also depends on the member's custom roles, on offers the organization redeemed, and on efficient mode and the model router in unified Chat and Cowork. Members who have the model router turned on can use some models in Chat and Cowork at any effort level, even if the setting turns those models off or limits their effort. Other products and features can have similar exceptions.